`identity.anthropic.com` and `auth.claude.com` divide the URLs of signing in with Claude (beta) between them. The first host carries the issuer, `https://identity.anthropic.com/users`, along with the discovery document and the key set. The second host carries the authorization endpoint, the pushed authorization request endpoint, and the token endpoint. The discovery document might omit an endpoint that an app needs. In that case, the app uses the general OAuth endpoint URLs that sign-in shares with Linked billing.